Halfway through a debugging session, Ravi's background connection process dies. His local server has vanished, and he braces for signing in to every remote server from scratch and deleting stale files.

A crash of `mcpdod`, the daemon behind the MCP Inspector's mcpdo tool (v2), costs less than that. Every connection it held is gone, and stdio servers lose their stdin, which normally ends them. That accounts for his missing local server. Stored OAuth tokens and secrets are unaffected.

No manual cleanup is needed. The next `mcpdo` command starts a fresh daemon, which clears the stale socket, reclaims the lock and writes a new token. The one thing that does not come back by itself is the set of connections: Ravi must re-establish each with `mcpdo connect` before running commands against it.